Rachel, a backend developer at an insurance firm, noticed a plugin called `deploy-helper` in Claude Code that she never installed. She disabled it in her own settings, yet it keeps loading, and she suspects a bug.

Claude Code is working as designed. Her administrator listed the plugin in managed settings, the organization-wide policy, using `extraKnownMarketplaces` to register a marketplace (a plugin catalog) and `enabledPlugins` to require plugins from it. After such settings reach a machine, Claude Code registers the marketplace and installs the plugins no later than the user's next session, which explains why it appeared on its own. Users can see these plugins in `/plugin`.

Turning one off at a user's own scope doesn't stop it from loading, because managed settings take precedence over every other scope. Only a change to the managed `enabledPlugins` value affects `deploy-helper`, so Rachel needs to ask her administrator.